Jonas, a solo contractor on a Claude Max plan, already uses GitHub's `gh` command-line tool. He contributes to private repositories where nobody has installed anything for Claude, and he wants Claude to work on them remotely.

Running one command in Claude Code in his terminal connects GitHub for cloud sessions, the Claude Code sessions that run on cloud infrastructure:

```
/web-setup
```

It sends his local `gh` CLI token to his Claude account. Sessions can then reach any repository that token can access, whether or not the Claude GitHub App is installed. The method is best for individual developers who already use `gh`.

Organizations with Zero Data Retention enabled or with the HIPAA configuration applied can't use `/web-setup`. On Team and Enterprise plans it stays hidden until an Owner turns on Quick setup. Auto-fix for pull requests and project threads still need the app installed.